Nobody who set up the ferry-timetable assistant on Claude Platform on AWS still works on the team, and the handover notes don't say whether activity reporting was ever enabled. The new developer wants to find out from a script.

One call to the Compliance API Activity Feed answers it. She sends `GET /v1/compliance/activities` to `aws-external-anthropic.{region}.api.aws`, using the region of one of her workspaces, with `anthropic-version: 2023-06-01`. The request is signed with AWS credentials whose principal has `aws-external-anthropic:ListComplianceActivities`.

A list in the response means the Compliance API is on, even when the list is empty. An event can take up to 2 business days to appear, including an `anthropic_access` event, the Access Transparency record of someone at Anthropic viewing data.

A 400 error reading `Compliance API is not enabled for this organization` means it's off. She then uses the **Compliance API** toggle, waits about 1 minute, and retries.